An application that sends messages and counts tokens on Claude Models on Google Cloud (Anthropic managed) needs `messages.create` and `messages.countTokens`, which the read-only `roles/claude.viewer` role lacks. Both are permissions on workspace resources, as is `environments.processWork`. The narrowest predefined IAM role that holds all workspace resource permissions, the Viewer's reads included, is Claude User, whose ID is `roles/claude.user`.